The owner of a returns-desk bot for an electronics shop knows that the prompt is outdated but fears an automated cleanup. A full rewrite might drop the refund policy or change the brand's tone without anyone noticing.

The `/claude-api prompt-audit` command, from the Claude API skill that ships with Claude Code, produces a patch to review. After reporting its findings, it proposes edits as a diff and lists what it deliberately left alone. In a support-desk example, it kept the refund window, the tone requirement and the quality bar, and one hunk read:

```text
-After any refund or escalation, verify twice before submitting: re-fetch
-the order, re-check every figure in your reply against the fresh lookup,
-and review the reply a second time for errors.
+Before submitting a refund or an escalation, re-fetch the order and confirm
+every figure in your reply matches the fresh lookup.
```

The owner reads the diff and checks the untouched list.